Knowing that someone opened the Claude Console is different from knowing what they changed in it. For Claude Models on Google Cloud (Anthropic managed), the first event appears in Cloud Audit Logs, specifically in the log type named Admin Activity. Actions taken after that point may not show up there. An administrator who wants Claude Console changes recorded needs to turn on the Compliance API and then read its Activity Feed.